`BetaOutputConfig`, `BetaContextManagementConfig` and `BetaMcpToolset` share a prefix and an endpoint in the Anthropic Java SDK. They serve task budgets, context editing and the MCP connector respectively, and all three Claude API features are called through `client.beta().messages()`. For a task budget, the output config wraps a `BetaTokenTaskBudget`:

```java
.outputConfig(BetaOutputConfig.builder().taskBudget(BetaTokenTaskBudget.builder()...))
```

The trailing dots stand for the rest of the builder chain.